**Q: I dug up four of my professor's old finals. My understanding is that the exam-forecast skill in Anthropic's law-student plugin would call that a moderate sample. Is that right?**

Yes. The exam-forecast skill in the claude-for-legal repository rates sample confidence by how many past exams it analyzed, and four lands in the middle band. The three ratings are thin for fewer than 3 exams, moderate for 3-5, and strong for 6 or more. The rating appears near the top of the forecast, on the "Sample confidence" line. With four exams, a student would need two more to reach the strong rating, while a student with only two would see the sample labeled thin.